**What must exist in SPIRE before the first Claude API call**

SPIRE has to be able to tell, from attributes of the running process or pod, which SPIFFE ID belongs to it. Without that mapping the workload is not ready to authenticate to the Claude API with a SPIRE identity. If the mapping was created earlier, note the SPIFFE ID it assigns and place it in the Anthropic federation rule under `subject_prefix`. Otherwise, create the mapping first. SPIRE calls this selector-to-identity mapping a registration entry, and each calling workload needs one.